A third to a half off the cost of each task, at the price of a few accuracy points: Anthropic measured that on research and knowledge work at the `low` setting. For applications unwilling to lose those points, the same runs offered a second result. Paying for `high` produced no measurable gain over `medium`, which was just as accurate and noticeably cheaper. These three levels belong to the Claude API's effort parameter, `output_config.effort`, present on some models. The results are directional, and the curve for a particular model may differ.